User profile setup on the Claude API begins with creating one user profile for each end customer, meaning each customer who uses Claude through the organization's product or platform. The organization sends that profile's ID on every request it makes for that end customer. The next step is a check: the organization confirms that its end customers' requests carry a user profile ID.